**Q: Ten turns into a chat on the Claude Messages API, I need to add a new rule for Claude. I assumed `messages` only takes user and assistant roles. Is there a way to add the rule late without losing my prompt cache?**

On supported models, `messages` accepts a third role. Insert a message with `"role": "system"` directly after a user turn, and keep it in that position in every later request. This is called a mid-conversation system message. It carries the same authority as the top-level `system` field, and adding it leaves the prompt cache valid for everything ahead of it.

```python
messages = [
    {"role": "user", "content": "Hello, Claude"},
    {"role": "assistant", "content": "Hello!"},
    {"role": "user", "content": "Can you describe LLMs to me?"},
    {"role": "system", "content": "From now on, answer in one paragraph."},
]
```

Confirm that your model supports the feature before you rely on it.